An infrastructure consultant named Tobias deploys client applications to three different cloud providers. He wants one set of instructions for Claude that covers all three, without mixing the details of one provider into a job on another.

For a skill that supports multiple domains or frameworks, the skill-creator skill in anthropics/claude-plugins-official recommends organizing by variant. Its illustrative example happens to match his case:

```
cloud-deploy/
├── SKILL.md (workflow + selection)
└── references/
    ├── aws.md
    ├── gcp.md
    └── azure.md
```

SKILL.md, the skill's main instruction file, holds the workflow and the logic for selecting a variant. Each provider gets its own file under `references/`, the folder for docs loaded into context as needed. The point of this layout, in the skill-creator skill's words, is that "Claude reads only the relevant reference file." A deployment to AWS would draw on `aws.md` and leave the other two unread.